Someone adjusting lights and thermostats through a smart-home assistant sends many short follow-ups. The first reply contained a block describing the device server's tools, and the developer is unsure whether to keep it in the history for turn two.

Keep it. The block is an `mcp_tool_listing`, produced by the MCP connector (beta) in the Messages API when it asks a remote Model Context Protocol (MCP) server for its tools. It appears under the `mcp-client-2026-09-15` or `mcp-client-2026-11-21` beta header.

Continuing the conversation takes two things. Send the assistant message back unchanged, with the listing block still in it. Also keep sending the beta header that the earlier request used. The API then works from the recorded tool list and doesn't ask the server again, so a change on the device server leaves the tools Claude receives in this conversation as they were.